**Handoff message to an Owner: the wiki connector needs to be added again**

Hi Priya,

Our wiki's MCP server sits behind an MCP tunnel in Claude Enterprise, and members can't complete OAuth sign-in yet. Adding a connector takes an Owner or Primary Owner, so the next step is yours.

*The method.* There are two. Tunnel OAuth configuration stores the sign-in URLs in a connector setting. Split metadata edits the two metadata documents, the authorization server's and the MCP server's, so that they list a tunnel hostname for Claude. Our desktop tools read those documents to sign in, and that alone points to Tunnel OAuth configuration. The same choice would follow if we couldn't edit both documents, if we preferred no tunnel hostnames in them, or if the server added its own issuer to the redirect after sign-in, as Keycloak does. Split metadata is for when none of these applies.

*The cost.* This method needs a new connector, so connected members have to connect again. Split metadata would have changed the `issuer` for each application that validates it, and members might have had to connect again there too.

*The client.* With this setting, the client is either dynamically registered or our own. Our server supports neither dynamic client registration nor Claude's OAuth client, which uses a Client ID Metadata Document. I registered our own client, set its callback URL to `https://claude.ai/api/mcp/auth_callback`, and recorded the client ID for you. When you turn the setting on, the form selects **Your own OAuth client**, which is what we want.

*What to tell members.* Their browser, not Claude, opens the authorization endpoint. That endpoint must be public or on a corporate network that the device is on. Ours is internal, so members need to be on our network when they sign in.